Babysitting a PR to merge is a pattern for pull requests that Claude opened. It extends the fix loop, in which Claude addresses a review comment and pushes the change. Teams wrap that loop in a custom slash command that sweeps the PR's unresolved review comments and failing checks, addresses them, and pushes the fixes. The command keeps going until the PR is green and the only thing left is code owner approval.